An online pharmacy's Zoom chat embed refuses to work on the staging site, and Marcus, the engineer on call, is about to step through his JavaScript event handlers line by line to find the bug.

The `contact-center/web` skill would have him check something else first. Part of the partner-built Zoom plugin for Claude in Anthropic's knowledge-work-plugins repository, it sets this hard guardrail for Zoom Contact Center web integrations: "Validate CSP and allow-list settings before debugging logic." CSP is the site's Content Security Policy. The order is the point of the rule: configuration is confirmed first, and application code is examined after that. Marcus therefore reviews the staging site's CSP and allow-list settings, and turns to his handlers once those are validated. The skill also links `troubleshooting/common-issues.md` and `RUNBOOK.md`, a 5-minute preflight and debugging checklist.